# Code review: loading arXiv chunks into Pinecone for a Claude agent

This Python ingestion script follows the Claude Cookbook tutorial "Claude RAG agents with LangChain v1" (March 14, 2024, pinecone-client 3.1.0). `pc` is the Pinecone client, `spec` its index specification, `embed` a LangChain `VoyageEmbeddings` object, `vec` a sample embedding and `dataset` the prechunked arXiv papers.

```python
index_name = "claude-3-rag"
if index_name not in pc.list_indexes().names():
    pc.create_index(index_name, dimension=len(vec[0]), metric="dotproduct", spec=spec)
    while not pc.describe_index(index_name).status["ready"]:
        time.sleep(1)
index = pc.Index(index_name)

data = dataset.to_pandas()
batch_size = 100
for i in range(0, len(data), batch_size):
    i_end = min(len(data), i + batch_size)
    batch = data.iloc[i:i_end]
    ids = [f"{x['doi']}-{x['chunk-id']}" for i, x in batch.iterrows()]
    texts = [x["chunk"] for _, x in batch.iterrows()]
    embeds = embed.embed_documents(texts)
    metadata = [
        {"text": x["chunk"], "source": x["source"], "title": x["title"]}
        for i, x in batch.iterrows()
    ]
    index.upsert(vectors=zip(ids, embeds, metadata, strict=False))
```

**Existence check: keep it.** `create_index` runs only when `claude-3-rag` is absent from the list of index names, so a second run goes straight to the existing index.

**Readiness loop: keep it.** A new index has to initialize, and the loop holds the script until `status["ready"]` is true before `pc.Index` connects.

**Batching: matches the tutorial.** Each pass embeds and upserts up to 100 chunks, and the pandas conversion makes the slicing easy.

**IDs: correct.** One paper yields many chunks, so the DOI is joined with the chunk number to make each ID unique.

**Metadata: do not drop `text`.** The agent's search tool later reads that field back as the retrieved content. `source` and `title` are stored beside it.

**Requested change.** Add `index.describe_index_stats()` after connecting, as the tutorial does, to see the index's dimension and vector count.